**Q: Valid arguments for `/legal-response` in Anthropic's Legal Productivity Plugin?**

The command takes an inquiry type, and the legal-response skill lists these common ones:

- `dsr` or `data-subject-request` covers data subject access, deletion or correction requests.
- `hold` or `discovery-hold` covers litigation hold notices.
- `vendor` or `vendor-question` covers vendor legal questions.
- `nda` or `nda-request` covers NDA requests from business teams.
- `privacy` or `privacy-inquiry` covers privacy-related questions.
- `subpoena` covers subpoena or legal process responses.
- `insurance` covers insurance claim notifications.
- `custom` uses a custom template.

The first five types have both a short and a long name. A litigation hold notice, for example, can be started with the short form:

```
/legal-response hold
```